**Why the Agent Proxy refuses to start with a hook installed**

A parent directory writable by its group or by everyone is enough to keep Claude Code's self-hosted Agent Proxy from starting, even when the hook file itself looks correct. The same refusal follows from loose write permissions on the hooks folder or the file, and from an owner that is neither root nor the proxy's account anywhere on that path. A missing execute bit, or something other than a regular file, also blocks startup. These conditions apply to the request hook, the executable named `request`.